`block_not_recorded` is an error code in Anthropic's beta Connector Request Blocks API, returned with HTTP status 503. It means that the members waiting on the connector were denied, but the Connector Request Block, which blocks one directory connector for the organization, could not be recorded. Repeating the request finishes the operation. The error's `details` field is a `BetaBlockNotRecordedErrorDetails` object, which carries the same code:

```
error_code: "block_not_recorded"
```